**Exceptions to account scope among telemetry destination permissions**

Account scope is the rule for telemetry destination permissions on Claude Platform on AWS, with exactly two exceptions. Both sit on the path `/v1/organizations/telemetry_destinations/{id}/workspaces/{workspace_id}` and apply to whichever workspace that path names, provided the destination's **Workspaces** option is **Selected**. A `POST` to the path is authorized by the IAM action `AddTelemetryDestinationWorkspace`, while a `DELETE` to it is authorized by `RemoveTelemetryDestinationWorkspace`.